# Product Brief: A Live Activity Feed for a Claude Travel Assistant

**Goal.** While Claude searches flights and hotels with tools, the interface lists what it says and reasons along the way. Claude's reasoning is called thinking and is returned in `thinking` blocks.

**Where it can ship.** Thinking with tool use has stable status on the Claude API, Microsoft Foundry, Claude Platform on AWS, Amazon Bedrock, Amazon Bedrock (bedrock-runtime), and Claude Models on Google Cloud in its Anthropic managed and Google managed forms. It is eligible for zero data retention (ZDR), and Covered Models carry restrictions.

**What the feed reads.** A comment Claude makes before a call has two possible forms: a `text` block, or on some models a progress update carried in a `thinking` block. The feed has to watch both.

On the following models, reasoning between tool calls is always delivered in thinking blocks:

| Family | Versions |
| --- | --- |
| Claude Fable | 5.2, 5.1, 5 |
| Claude Mythos | 5.2, 5.1, 5, Preview |
| Claude Opus | 5.6, 5.5, 5, 4.8, 4.7 |
| Claude Sonnet | 5.6, 5.5 |

**A constraint on the first step.** One proposal was to force the flight search by setting `tool_choice` to `any` or `tool`. With adaptive thinking, where Claude reasons as the request requires, that makes the call the first thing in the response and leaves out the thinking block, so the feed would have nothing to show beforehand. Models that lack support for forced tool use would refuse every such request. The assistant therefore uses `auto`, and its prompt says when the search tool should be called, which leaves Claude room to think first.